Rafael, a paralegal, opens a trial copy of the weekly launch memo and notices a legal marking at the top. He wants to know what wrote the file, where the marking came from, and whether anyone needs to check it.

The file is produced by `memo-writer`, a worker in Launch Radar, the Claude Managed Agent template in anthropics/claude-for-legal. It is the only worker with Write access. Its tools are `Read`, `Write` and `Edit`, it has no connectors, and it saves the memo as `./out/launch-radar-<date>.md`.

The marking is the privilege header: `memo-writer` prepends the work-product header taken from the plugin config. It does need checking. The README says to confirm the exact marking with the GC (general counsel) before deploying, because per-jurisdiction variations apply. Rafael should send the wording to the GC first.